Server certificate, in a Claude Enterprise MCP tunnel, means the credential by which Anthropic identifies your proxy. A certificate created by the setup component of the tunnel stack is valid for 90 days. Who arranges its renewal depends on the deployment method. On Helm, the chart schedules renewal. On Docker Compose, scheduling renewal is your job. Requests through the tunnel fail once the certificate expires.